Who actually moves the pointer when Claude operates a desktop app through the Messages API? The developer's own program does. It reads the tool calls in Claude's response, carries out every click or typing action on the desktop, and sends back what happened. Claude itself never connects to that machine at any point. This division of work, in which Claude requests actions and the calling program executes them, is how computer use operates.